**`oneOf` with `const` and `title` in MCP single-select enums**

A `oneOf` array of objects, each with `const` and `title`, is how SEP-1330 attaches display titles to a single-select enum in a standards-compliant way. SEP-1330 is a Model Context Protocol (MCP) proposal created on 2025-08-11. The `oneOf` array takes the place of the `enum` array; `const` carries the value and `title` carries its display name.

```json
{
  "type": "string",
  "oneOf": [
    { "const": "low", "title": "Low priority" },
    { "const": "high", "title": "High priority" }
  ]
}
```

The proposal is a historical record, so the current MCP specification has the final say.